`retrieve` on `client.beta.sessions` takes a session ID, such as `"sesn_011CZxAbc123Def456"`, and resolves to the details of that Claude Managed Agents session. Two of the fields on the returned object are `status` and `usage`. The method sits in the beta namespace of the TypeScript package `@anthropic-ai/sdk`.

```typescript
import Anthropic from "@anthropic-ai/sdk";

const client = new Anthropic();
const session = await client.beta.sessions.retrieve("sesn_011CZxAbc123Def456");
console.log(session.status, session.usage);
```